Before a self-hosted Claude Managed Agents server talks to a Git host for a session's repository or to an MCP server, you must allow it, and OAuth authorization servers for workload authorization grants must be listed by you. Token endpoints carry a further condition. Whether an endpoint refreshes an `mcp_oauth` vault credential or is named by one of those authorization servers, the server contacts it only if its host appears in `mcp.allowed_hostnames`.